Find missing sessions is a Claude Desktop feature that Anthropic shipped the week of December 14–18, 2026. It sits on the page that lists all of a user's Code sessions. Using it brings back sessions on that computer that had disappeared from the list, so its reach is the computer where Claude Desktop is being used.